**Renderer delegate cleanup in the Zoom Windows Meeting SDK**

The renderer delegate is the app object that receives raw video frames from the Zoom Windows Meeting SDK. According to the Zoom plugin's raw video capture guide, the SDK deletes this object automatically, so the app must not call `delete` on it. Cleanup consists only of setting the `videoHelper` and `videoDelegate` pointers to `nullptr`:

```cpp
// Renderer delegate is automatically deleted by SDK
// Don't call delete on videoDelegate yourself!

// Just null out the pointer
videoHelper = nullptr;
videoDelegate = nullptr;
```